`.agent(...)` and `.environment_id(...)` are set on `SessionCreateParams::builder()` in the Anthropic Rust SDK. The first selects the agent for a Claude Managed Agents (beta) session, and the second selects its environment. Each takes the ID of a resource that already exists. Agents are persistent, so one is created once and referenced by its ID.

```rust
let params = SessionCreateParams::builder()
    .agent(&agent_id)
    .environment_id(&environment_id)
    .build();
let session = client.beta().sessions().create(params).await?;
```